**An untouched project whose chats never disappear**

Hana administers Claude Desktop for a logistics firm that deploys it with its own model provider. She set a period after which old chats and tasks are deleted, yet one Cowork project that nobody has opened for longer than that still has all of them.

Two things hold off the deletion. A scheduled task that is on keeps the project's chats and tasks, unless the organization has turned off scheduled tasks. A reminder still to come in one of the project's tasks or threads keeps them too. The scheduled task's own past runs are handled differently: they are deleted one by one, by age, unless the project coordinator is on and can run on that computer. Hana asks the project's owner to look for an active scheduled task or a pending reminder.